A drafted reply to a GitHub issue on Anthropic's claude-cookbooks repository is meant to be concise, friendly and professional in manner, and to thank the contributor for engaging. Claude receives these instructions from the Response Tone Guidelines of the `review-issue` command, which lives in the repository at `.claude/commands/review-issue.md` and handles reviewing and responding to issues.